**Q:** My migrated project showed up in my Claude account with no memory. I had memory off in Claude Enterprise at the time. Is it gone for good?

**A:** It still exists. Where memory migration and **Chat and Cowork unified** are on, a migrated project that Claude Desktop moves while your memory setting is off goes without its memory, which stays in Claude Enterprise on your computer. Anthropic can turn on a later upload for your organization. With it on, Claude Desktop 7.37095.0 or later adds that memory to the project in your Claude account once memory is on for you. The memory isn't added if you've shared or archived the project since it moved, or if your organization is HIPAA-ready.